**Q: Skipped `AskUserQuestion`, TypeScript Agent SDK. What exactly does `canUseTool` return?**

The `canUseTool` callback returns `behavior: "allow"` with an `updatedInput` that passes the original questions back, describes the skip in `answers`, and flags it in `annotations`:

```typescript
return {
  behavior: "allow",
  updatedInput: {
    questions: input.questions,
    answers: { "Which database should I use?": "The user skipped this question" },
    annotations: { "Which database should I use?": { unanswered: "skipped" } }
  }
};
```

Both `answers` and `annotations` are keyed by the question text, here "Which database should I use?". The `unanswered: "skipped"` annotation lets you distinguish a skip from an answer in `tool_use_result`. Include that annotation only when `SDKSystemMessage.capabilities` lists `ask_user_question_unanswered_v1`; otherwise omit it and keep the `answers` entry.